Moving text out of CLAUDE.md and into a Claude Code rule does not by itself save any context. If the rule has no file scope, the content still loads in every case and still consumes tokens all the time, exactly as it would have in CLAUDE.md. Anthropic makes this point in its June 18, 2026 article on steering Claude Code. The case it describes is the unscoped rule, meaning one that omits `paths:`.